Six places are off limits for the values of a plant's labor rate, burden rate, margin rules and downtime cost: customer-facing artifacts, the readable setup summary, the config profile page, the gaps list, sample data and logs. Internal outputs may show them, which is why `quote-build`'s cost-basis sheet and the morning report's priced downtime can contain the figures. The dividing line is where a value is stored and who sees it, not concealment from everything that uses it. That principle is set by the `onboarding` skill in the Claude for Manufacturing plugin.